# Worked Example: Summarizing a Wikipedia Article with `claude-haiku-5-5`

This example uses the Anthropic Python library and Claude Haiku to summarize Wikipedia's article on the 96th Academy Awards, following the Claude Cookbook recipe for web page summaries.

Begin by installing the library. Run `pip install anthropic` in a terminal, or `%pip install anthropic` in a notebook cell. Then run the script:

```python
import requests
from anthropic import Anthropic

client = Anthropic()
MODEL_NAME = "claude-haiku-5-5"

url = "https://en.wikipedia.org/wiki/96th_Academy_Awards"
headers = {
    "User-Agent": "claude-cookbook-example/1.0 (https://github.com/anthropics/claude-cookbooks)"
}
response = requests.get(url, headers=headers, timeout=30)
if response.status_code == 200:
    page_content = response.text
else:
    print(f"Failed to fetch the web page. Status code: {response.status_code}")
    exit(1)

prompt = (
    f"<content>{page_content}</content>Please produce a concise summary of the web page content."
)
messages = [{"role": "user", "content": prompt}]
response = client.messages.create(model=MODEL_NAME, max_tokens=2048, messages=messages)
print("".join(block.text for block in response.content if block.type == "text"))
```

`Anthropic()` creates the Claude API client, and `MODEL_NAME` holds the model ID that selects Claude Haiku.

The `headers` dictionary matters because the target is Wikipedia. Wikimedia wants a `User-Agent` that identifies the client, and a request carrying the python-requests default is rejected with status 403.

Between the download and the prompt, nothing transforms the page: the raw `response.text` is inserted directly, without a parsing step. The last line keeps only text blocks, since the reply may start with a thinking block.

In the recipe's run, `claude-haiku-5-5` replied with a concise summary. It opened with the ceremony's date and venue (March 10, 2024, at the Dolby Theatre), then listed key points in bullets, such as the seven awards won by *Oppenheimer* and a U.S. audience of about 19.49 million viewers.